# Self-test: Claude platforms and the cloud accounts that cover them

A linked cloud account is an AWS account, Google Cloud project, or Azure subscription that your organization has proved to Anthropic that it administers, so that the Anthropic programs you're approved for can apply there. Try each exercise before reading its answer.

**1. Name every platform that a link can cover.**

Answer: Amazon Bedrock, Claude Platform on AWS, Claude Models on Google Cloud (Anthropic managed), Claude Models on Google Cloud (Google managed), and Claude in Microsoft Foundry. Coverage doesn't guarantee that a given program works there. If a platform doesn't offer the program, linking can't add it.

**2. How do those platforms divide among the three clouds?**

Answer: two, two, and one. An AWS account link covers two platforms, a Google Cloud project link covers two, and an Azure subscription link covers one, which makes five.

**3. One Google Cloud project uses Claude Models on Google Cloud in both variants. How many links does it need?**

Answer: one. Linking the project covers the Anthropic managed variant and the Google managed variant.

**4. Your staff use Claude through an Azure subscription. What does linking it cover?**

Answer: Claude in Microsoft Foundry, and no other platform.

**5. Change exercise 4 so that your own customers use Claude through your product on Claude in Microsoft Foundry. Who does the linking?**

Answer: your Anthropic account team, which links your Foundry organization. You don't link the Azure subscription yourself in this case.

**6. Does a completed link approve you for a program?**

Answer: no. Your organization still needs approval for each program, such as the Cyber Verification Program.